**Q: I work in claims, so I care about what lands on an approval. How does Anthropic's prior auth skill tell Claude to handle authorization numbers?**

The Decision & Notification subskill of the Prior Authorization Review skill (anthropics/healthcare on GitHub) tells Claude to use unique authorization numbers in the proper format for claims processing. It lists two related mistakes to avoid: using fake or improper authorization number formats, and approving a request without an authorization number and validity dates.

The template for the decision record, `waypoints/decision.json`, shows the format of these fields, each of which may also be null:

```
"auth_number": "PA-YYYYMMDD-XXXXX" or null,
"valid_from": "YYYY-MM-DD" or null,
"valid_through": "YYYY-MM-DD" or null,
```

An approved request needs the number together with its validity dates.